`streamInput(stream)` and `close()` are methods on the `Query` object that `query()` returns in the TypeScript Agent SDK. `streamInput()` takes an async iterable of `SDKUserMessage` values and streams those user messages to the session; when the stream ends, the SDK closes the session's input. `close()` goes further: it forcefully ends the query, terminates the underlying process and cleans up all resources.

```typescript
streamInput(stream: AsyncIterable<SDKUserMessage>): Promise<void>;
close(): void;
```